**Q: Claude already sends a SHA-256 in the file argument. Can't my MCP server trust it, or use a cheaper hash from storage?**

Neither verifies the file. In the experimental `io.modelcontextprotocol/files` extension, the file argument's `digest` is the SHA-256 of the bytes in base64url with no padding:

```json
"digest": {
  "algorithm": "sha-256",
  "value": "uU0nuZNNPgilLlLX2n2r-sSE7-N6U4D6ZVe-_rYh2sU"
}
```

Rely on it only after you verify it. On the second call of the upload, hash the bytes yourself, or compare a SHA-256 that your storage computed. A value from the client or a weaker hash doesn't count. If your schema requires a digest and it doesn't match, return a result with `isError: true` and don't run the tool.